**Keeping a path with spaces in one piece**

A path that Claude Code substitutes for a plugin variable like `${CLAUDE_PLUGIN_ROOT}` or `${CLAUDE_PROJECT_DIR}` may contain spaces, and it needs to reach the program as a single argument. For monitor commands and for hooks written in shell form, double quotes around the variable hold the path together as one word. Hook commands have an option that avoids quoting altogether: listing each path as its own entry in `args`, which is called exec form.